`client.leave()` is the Zoom Video SDK for Web method for exiting a session, and its argument changes who is affected. Called with no argument, it removes the current user while the other participants stay. Called with `true`, it ends the session for all participants, which the Zoom plugin's video-sdk/web skill marks as host only.

```javascript
// Leave session (others stay)
await client.leave();

// End session for ALL participants (host only)
await client.leave(true);
```